**Q: When my skill is running, it has Claude's context window to itself, so length shouldn't matter. Correct?**

A: No. The skill-creator skill in Anthropic's financial-services repository has a core principle named "Concise is Key," and it opens with the statement "The context window is a public good." The reason given is that a skill shares the context window with everything else Claude needs: the system prompt, the conversation history, other skills' metadata and the actual user request. Your skill is one occupant among several, and the principle asks authors to keep it concise because that space is shared.